**Claude finds my OneNote notebook in search, then fails with a mime type error when reading it. Is this a bug?**

This is expected, because Claude's Microsoft 365 connector doesn't support OneNote. With a work or school account, notebooks do show up in search results, but an attempt to read one returns this error:

```
mime type 'application/msonenote' is not allowed
```

To get the content into Claude, export the OneNote pages or sections you need to Word or PDF, and save the export in the same library. Word and PDF are both formats that the connector reads, so you can then ask Claude about the exported file instead of the notebook.